# Troubleshooting `AnthropicGoogleCloud` configuration

This entry covers the TypeScript package `@anthropic-ai/google-cloud-sdk`, the client for Claude Models on Google Cloud (Anthropic managed).

**`ANTHROPIC_API_KEY` is set but has no effect.** That is intended. The client ignores the base SDK's Anthropic credential sources, namely `ANTHROPIC_API_KEY`, `ANTHROPIC_AUTH_TOKEN` and profile config files. The Google bearer token is the only `Authorization` header it ever sends, so Google credentials are the thing to check.

**Some routes work without a workspace id and others do not.** The organization-level routes `/v1/organizations/*`, `/v1/compliance/*` and `/v1/user_profiles` need none. For all other routes, `workspaceId` is required whenever the client derives its base URL. Pass a value of the form `wrkspc_...` or set `ANTHROPIC_GOOGLE_CLOUD_WORKSPACE_ID`.

**Requests go to an unexpected address.** Look for a `baseURL` option or an `ANTHROPIC_GOOGLE_CLOUD_BASE_URL` variable. Either one overrides the URL that would otherwise be built from `project`, `location` and `workspaceId`.

**A bearer token is sent although the proxy already authenticates upstream.** Skipping the token requires the `skipAuth` option in code, since no environment variable exists for it. Combined with an explicit `baseURL`, the workspace id can be dropped as well:

```ts
const client = new AnthropicGoogleCloud({
  baseURL: 'https://my-proxy.example.com',
  skipAuth: true,
});
```

**Misconfiguration surfaces only at the first request.** This can happen when the GCP project is resolved lazily from Google credentials. Adding `await client.ready` after creating the client makes it fail fast instead of waiting for that request.